`apierr.RequestID`, where `apierr` is an `*anthropic.Error` in the Anthropic Go SDK, is copied from the headers of the Claude API's error response. It is useful when troubleshooting a failed call with Anthropic support. The same information also reaches plain error text: for an error status, `err.Error()` includes the status code along with the request ID, if there is one.

```go
var apierr *anthropic.Error
if errors.As(err, &apierr) {
	println("Request ID:", apierr.RequestID)
}
```